**Do I really have to read messages just to discover file IDs? It feels like there should be an index.**

For most content, yes, you do. The Claude Enterprise Compliance API downloads files and artifacts by ID and doesn't list them independently. IDs come from two places. The chat messages endpoint returns `files`, `generated_files` and `artifacts` arrays on each message, and the project attachments endpoint supplies IDs for project-level uploads.

The single exception covers artifacts that List code artifacts returns, such as Claude Docs documents, which you can list directly.

Record where each ID came from as you collect it. You pick the endpoint from that origin and from whether you want the content or only the metadata. An ID from `generated_files`, for instance, goes to Download a Claude-generated file or Get generated-file metadata.